Who can use a plugin in a Claude Enterprise organization is expressed differently depending on who owns it. A member-owned plugin has shares, which the Plugins API lists through `GET /v1/organizations/plugins/{plugin_id}/shares`. An organization-owned plugin has installation settings. Because of this split, a `404` is the expected answer when a member-owned plugin's ID is sent to the endpoints under `/v1/organizations/plugins/{plugin_id}/installation_settings`.